**Following one tool call from agent definition to approval**

A tool call in Claude Managed Agents (beta) is shaped in two places of a C# application: where the agent is defined, and where session events are read.

The definition comes first. This agent runs on `claude-opus-5-6`, uses the agent toolset with the `auto` permission policy as its default, and has web fetch and web search disabled. Enable those two only for work that needs the web.

```csharp
var toolset = new BetaManagedAgentsAgentToolset20260401Params
{
    DefaultConfig = new() { PermissionPolicy = new BetaManagedAgentsAutoPolicy() },
    Configs =
    [
        new BetaManagedAgentsWebFetchToolConfigParams { Enabled = false },
        new BetaManagedAgentsWebSearchToolConfigParams { Enabled = false },
    ],
};
var agent = await client.Beta.Agents.Create(new()
{
    Name = "Coding Assistant",
    Model = new BetaManagedAgentsModelConfigParams { ID = "claude-opus-5-6" },
    System = "You are a helpful coding assistant.",
    Tools = [toolset],
});
```

During a session, a toolset call under `auto` may stop and wait for the developer's approval. The reply comes from the loop that consumes the streamed events, and it takes the form of a confirmation event:

```csharp
var events = client.Beta.Sessions.Events;
Task Send(BetaManagedAgentsEventParams e) => events.Send(session.ID, new() { Events = [e] });
Task Confirm(string id, bool allowed) =>
    Send(new BetaManagedAgentsUserToolConfirmationEventParams { ToolUseID = id, Result = allowed ? "allow" : "deny" });
```

The decision can come from a person or from the application's own rule. For a run that nobody watches, deny, and never approve all paused calls wholesale.

Custom tools take a different path by default. A `BetaManagedAgentsCustomToolParams` tool runs with no approval step, and it gains one only through its own `PermissionPolicy`.